`client.messages().batches().create(...)` submits a batch to the Claude Message Batches API from the Anthropic Java SDK. It takes `BatchCreateParams` and returns a `MessageBatch`, which exposes `id()` and `processingStatus()`. Both classes live in `com.anthropic.models.messages.batches`.

```java
import com.anthropic.models.messages.batches.BatchCreateParams;
import com.anthropic.models.messages.batches.MessageBatch;

MessageBatch batch = client.messages().batches().create(BatchCreateParams.builder()
    .addRequest(BatchCreateParams.Request.builder()
        .customId("request-1")
        .params(BatchCreateParams.Request.Params.builder()
            .model("claude-opus-5-6")
            .maxTokens(16000L)
            .addUserMessage("Summarize climate change impacts")
            .build())
        .build())
    .build());

System.out.println(batch.id() + " " + batch.processingStatus());
```